# Which Fix Applies? A Decision Guide for Zoom WebSockets

The partner-built Zoom plugin for Claude, kept in Anthropic's knowledge-work-plugins GitHub repository, contains a troubleshooting guide for Zoom WebSockets event subscriptions. The branches below sort its advice by what a developer observes.

**If you are searching for a shared `wss://...` address,** you will not find a generic endpoint that works for everyone. The guide explains that your connection depends on your own subscription, given by its `subscriptionId`, together with an access token.

**If an existing connection drops when another one opens,** suspect the single-connection limit. Each subscription gets one connection, and a new one may close its predecessor. The guide's advice is to ensure that exactly one connection per subscription is active.

**If disconnects recur or the client loops while reconnecting,** apply all three of the guide's fixes for this symptom:

- Renew the access token ahead of time and reconnect with the fresh token.
- Retry with exponential backoff and jitter, which means waits that lengthen after each failure, varied by a random amount.
- Hold the subscription to one active connection.

**If no events arrive,** look at the subscription and at the client's handling of messages. The guide recommends verifying the subscribed event topics in Marketplace and then producing an event that you really did subscribe to. It also recommends writing the raw incoming messages to a log, so that you can validate how your code parses them.